Customer-traffic EFS, in full Enterprise Frontier Safeguards for a platform's customers, lets a company that serves Claude to its own customers keep their safety data in a bucket held by the company or by the customer. Its status is beta, and it works on select models only. It is available under the company's agreement with Anthropic and requires Anthropic's approval. The main setup steps in the guide for platforms are written for Claude Platform, so a company serving Claude through Amazon Bedrock, Claude Platform on AWS or Google Cloud follows other steps.